**We call Claude on Bedrock through Converse in one service and InvokeModel in another. Do the EFS IDs go in the same place?**

They don't. A platform's Enterprise Frontier Safeguards (EFS) request names two things, the end customer's Bedrock project and its linked user profile, and the placement depends on the API:

- **`Converse`:** put `projectIdentifier` in the body and `user_profile_id` inside `additionalModelRequestFields`.
- **`InvokeModel`:** the `X-Amzn-Bedrock-ProjectIdentifier` header holds the project ID, and `user_profile_id` goes in the body.
- **Messages:** the `anthropic-workspace-id` header holds the project ID, and `user_profile_id` goes in the body.

The streaming version of each API follows the same rule as its non-streaming counterpart. If you use an AWS SDK, supply the project ID as `projectIdentifier`.